Fatima, a real estate agent, wanted to speak a few notes to Claude after a showing. She tapped the microphone on the Claude panel on her Android home screen for the very first time, and a short message came up. She wondered whether she had pressed the wrong thing.

She hadn't. That panel is the Claude Android widget, and its microphone button starts a new chat and begins voice dictation. The first time a person uses this feature, a brief explanation appears about how automatic recording works. Fatima can read it to learn how recording behaves and then go on with dictating her notes. She may also need to grant voice permissions if she hasn't already done so. The widget is available on Android 8.0 Oreo and above, and dictated interactions started from it count toward her usage limit.